Sending each Zoom WebSocket message to the right code can be done with a lookup table keyed by event name:

```javascript
const eventHandlers = {
  'meeting.started': (payload) => {
    console.log(`Meeting started: ${payload.object.topic}`);
    updateMeetingStatus(payload.object.id, 'in_progress');
  }
};
```

Inside `ws.on('message', (data) => {...})`, the code runs `JSON.parse(data)`, reads `eventHandlers[event.event]` and calls `handler(event.payload)` if an entry exists; otherwise it logs `Unhandled event: ${event.event}`. The Zoom plugin, a partner-built Claude plugin, shows this pattern in its WebSockets event reference, where the table is named `eventHandlers`.